When a workload of Claude Messages API requests does not need immediate answers, it can run at half the standard price. The trade is asynchronous processing: responses are retrieved later, once the work has been processed. A job that summarizes thousands of documents overnight fits this pattern well. The feature that offers the 50% pricing is the Message Batches API, and its endpoint is `POST /v1/messages/batches`.